# Decision Guide: Which Zoom Read Scope Fits the Call?

Zoom's granular OAuth scopes are strings tied to particular API endpoints. In the granular scopes reference of the Zoom plugin for Claude (anthropics/knowledge-work-plugins), some endpoint groups share one read scope and others split reading across several. Each `zoom_events` scope named here also comes in an `:admin` variant.

**Reading Zoom Commerce subscriptions?** One scope is enough: `zoom_commerce:read:subscription:admin`. It applies to details or changes/versions for a subscription number, to a Zoom partner's paid or trial subscriptions, and to an end customer's trial details found by Zoom account number or trial ID.

**Reading Zoom Events attendee actions?** Decide between event and session level. Event attendee actions are listed with `zoom_events:read:list_attendee_actions`, and session attendee actions with `zoom_events:read:list_session_attendee_actions`. Changing them takes `zoom_events:update:batch_attendee_actions` or `zoom_events:update:batch_session_attendee_actions` respectively.

**Reading about event emails?** Pick `zoom_events:read:list_emails_status` for sent status and `zoom_events:read:list_email_types` for email types.

**Reading event access links?** A list needs `zoom_events:read:list_access_links`, and getting a link needs `zoom_events:read:access_links`. Creating, updating and deleting are separate: `zoom_events:write:access_links`, `zoom_events:update:access_links` and `zoom_events:delete:access_links`.

**Reading exhibitors?** Choose `zoom_events:read:list_exhibitors` to list them, `zoom_events:read:exhibitor` to get one, and `zoom_events:read:list_sponsor_tiers` to list sponsor tiers. Changes use `zoom_events:write:exhibitor` to create, `zoom_events:update:exhibitor` to update and `zoom_events:delete:exhibitor` to delete.